A platform engineer running Claude Code on Amazon Bedrock has limited how deeply sessions may reason, and wonders whether a teammate's command-line flag or a subagent's configuration can slip past the limit. Her limit is the `maxEffortLevel` setting (v2.1.267 or later), which caps the effort level, meaning how much Claude reasons.

The cap covers levels from `/effort`, the `/model` picker, `--effort`, the `CLAUDE_CODE_EFFORT_LEVEL` environment variable, the `effort` frontmatter of a skill or subagent, and the model's own default. With `"maxEffortLevel": "medium"`, a request for `xhigh` runs at `medium`. This holds on every provider, including Amazon Bedrock, Google Cloud's Agent Platform and Microsoft Foundry. She shouldn't treat it as absolute, however: Claude Code enforces the cap on the client, so some requests can run above it.